**How do I tell if a response field was really set in the Anthropic Go SDK?**

*An int on a Claude API response struct reads `0`. Did the API send zero, or nothing?*

Ask the field's metadata. Response structs in the Anthropic Go SDK have a `JSON` field with one entry per property, and each entry has a `.Valid()` method. It reports true when three things hold: the property was in the response, it wasn't `null`, and it unmarshaled successfully. When it reports false, the struct field is left at its zero value, such as `""` or `0`.

With an illustrative `Animal` response struct that has `Name`, `Owners` and `Age`:

```go
raw := `{"owners": 1, "name": null}`

var res Animal
json.Unmarshal([]byte(raw), &res)

res.JSON.Owners.Valid() // true;  res.Owners is 1
res.JSON.Name.Valid()   // false; res.Name is ""
res.JSON.Age.Valid()    // false; res.Age is 0
```